**`jwks_uri` resolution and the other key tests**

`jwks_uri` is the address of an issuer's public keys (JWKS) inside its OIDC discovery document. To test a `discovery`-mode Workload Identity Federation issuer on Claude Platform, fetch this over public HTTPS on port 443 and confirm that `jwks_uri` resolves:

```text
<jwks.discovery_base or issuer_url>/.well-known/openid-configuration
```

An `explicit_url` issuer is tested by fetching its JWKS URL directly. For an `inline` issuer, confirm that the signing key has not rotated since you registered the keys.